**Why a review case query can return slightly older cases**

A client that asks the Claude API's beta List Review Cases endpoint for compliance review cases changed at or after some time may receive a few whose timestamp falls a little earlier. This is intended, because it keeps a sync from missing any change, and it belongs to the `updated_at[gte]` filter. The other bounds on the last change are `updated_at[gt]`, `updated_at[lt]` and `updated_at[lte]`. To bound when Anthropic sent a case, use `created_at[gt]`, `created_at[gte]`, `created_at[lt]` or `created_at[lte]`. All take date-time values.

```
GET /v1/compliance/review/cases?updated_at[gte]=2019-12-27T18:11:19.117Z
```